**When agent memory reached the Anthropic Python SDK**

Memory for Claude Managed Agents first came to the Anthropic Python SDK as a public beta on 2026-04-23, in version 0.97.0. A beta header for agent memory followed on 2026-07-02, in version 0.116.0. Its name carries a date later than the release that added it: `agent-memory-2026-07-22`.